**`new() { OpenTelemetry = false }`: scope of the setting (Anthropic C# SDK)**

`new() { OpenTelemetry = false }` constructs an `AnthropicClient` with its OpenTelemetry spans turned off. The effect covers that single client instance of the Anthropic C# SDK. A second client created in the same program without the setting is a separate case, and its spans go to any tracer provider that has added `com.anthropic.sdk.csharp*`.

```csharp
AnthropicClient client = new();
AnthropicClient quietClient = new() { OpenTelemetry = false };
```